Two engineers at a bike-share company disagree about their trip-statistics assistant. One wants to include the CSV text in each question because it is simple. The other wants to upload the file and have Claude run code against it.

Anthropic compared the two designs on 25 aggregate questions over a 1,862-row public CSV, with reference answers computed by pandas. The questions covered sums, filtered counts, group-bys and a date filter.

Pasted into the prompt, the table was about 91,000 input tokens on every request. Claude Sonnet 5 answered 7 of 25 correctly, and the run cost $5.01. Uploaded with the Files API and queried with code execution, the same table gave 25 of 25 correct for $0.40, about a twelfth of the cost. Claude Opus 5 showed the same pattern. Neither approach used prompt caching.

For aggregate questions over trip data, these results favor the Files API plus code execution on both accuracy and cost.